**Connecting automated systems to MCP servers**

An automated system that must reach a Model Context Protocol (MCP) server with no interactive user authorization needs machine-to-machine authentication. OAuth 2.0 defines a flow for this in section 4.4 of RFC 6749, the client credentials flow. MCP supports that flow through an extension named OAuth Client Credentials, whose identifier is `io.modelcontextprotocol/oauth-client-credentials`.